**What comes back after archiving an agent on Amazon Bedrock**

When a request to archive a Claude Managed Agents agent on Amazon Bedrock succeeds, the status code is 200 and the body is an agent object. Code that handles the reply from `POST /anthropic/v1/agents/{agent_id}/archive`, the beta Archive Agent endpoint, should expect a Managed Agents `agent` in its Amazon Bedrock form. The name of that type in the Claude API is `BetaManagedAgentsBedrockAgent`.